**Q: Just created an MCP tunnel in the Claude Console. Which values should I write down no matter how I deploy?**

Record two identifiers, both shown on the tunnel detail page and needed by both deploy paths for MCP tunnels on Claude Platform (research preview):

- The tunnel ID, which looks like `tnl_...`.
- The tunnel domain, which looks like `abcd1234.tunnel.anthropic.com`.

The domain gets used in two places: as the `tunnel_domain` of the proxy in your tunnel stack, and in the SAN (subject alternative name) of the server certificate. Beyond these two values, your list depends on how credentials are provisioned. Programmatic access adds the federation rule ID and organization ID, while the manual flow adds the tunnel token and a CA certificate that you generate and register.